**Finding out why a key failed validation**

The reason that a customer-managed encryption key (CMEK) failed validation on Claude Platform appears in the `error` field of the Admin API's validation response, alongside a `status` of `failure`. A key that passes returns `{"type": "external_key_validation", "status": "success", "error": null}`. To get either result in the Python SDK, pass the external key ID to `client.organization.external_keys.validate` and read both fields:

```python
client = anthropic.Anthropic()

validation = client.organization.external_keys.validate("ekey_<id>")
if validation.status == "failure":
    print(f"error: {validation.error}")
```